**Claude Console limits for EFS tasks and their API replacements**

The Claude Console doesn't cover every task for a platform offering Enterprise Frontier Safeguards (EFS) to its customers. It has no download for the eligibility list, so that file is downloaded with the API. When the **Eligibility list version** control is missing, the Console can't record a list match, and a customer found on the list is marked with the API. When **Add user profile** is missing, create the user profile with the API.